**Q: In the Python poller for Managed Agents, do I give the environment key to the client or to the poller?**

Both. For self-hosted Claude Managed Agents (beta), the host reads two variables, uses the key as the client's `auth_token`, and passes it again as `environment_key`:

```python
environment_key = os.environ["ANTHROPIC_ENVIRONMENT_KEY"]
environment_id = os.environ["ANTHROPIC_ENVIRONMENT_ID"]
async with AsyncAnthropic(auth_token=environment_key) as client:
    async for work in client.beta.environments.work.poller(
        environment_id=environment_id,
        environment_key=environment_key,
        auto_stop=False,
    ):
        await launch_container(work)
```

Here `launch_container` is your own function that starts a sandbox, and that sandbox owns the stop call, hence `auto_stop=False`. The key is for the poller on the host. It gives access to every session in the environment, so never forward it into a launched sandbox.